Administrators who preferred Auto mode's built-in safety check over one run by their gateway's provider had an opt-out in Claude Desktop 6.28899.2, released 2026-11-19. It applied once users had relaunched the app, and it was temporary, holding only as long as Claude Code keeps the built-in check. One placement is ruled out: a Claude apps gateway fails to start if the setting appears in `gateway.yaml`. The opt-out is the value `false` on the managed configuration key `inferenceGatewayAutoModeServerChecks`.